**Briefing: Wiley Scholar Gateway in the Claude marketplace**

Wiley Scholar Gateway is a connector for Claude, listed in the Claude marketplace under the tagline "Enhance responses with scholarly research and citations". Its listing makes three linked claims: one about where the material comes from, one about what Claude produces with it, and one about what the user gains.

*Where the material comes from.* The Wiley Scholar Gateway Connector searches current literature from Wiley journals. The stated purpose of that search is to deliver evidence-backed answers, and those answers come with complete source metadata, meaning the descriptive details that identify each work being drawn on.

*What Claude produces.* According to the listing, the connector enables Claude to generate responses grounded in peer-reviewed sources. These responses carry verifiable citations and DOI links. A DOI, or digital object identifier, is a persistent identifier assigned to a publication, so a DOI link points a reader to the specific work cited.

*What the user gains.* The listing says that this arrangement lets a user verify that claims are backed with sourced research. It presents that ability to check as the means of "ensuring your Claude-assisted research meets professional research standards". That statement is the listing's own claim about the product.